Members of a Claude Enterprise organization who want Claude to coordinate work across threads need the new version of projects, which is in beta and doesn't support sharing. For members whose role is "Custom," access comes from their custom roles, as long as the organization has the feature turned on. The capability to grant in the role is called Projects (beta).